Fast mode, requested with `speed: "fast"`, frequently lies behind 400 errors on retries made by client-side fallback, the beta Claude Platform SDK middleware that resends refused requests to listed models. The retry inherits the first request's settings, fast mode among them, and the fallback model might not accept it. The general remedy for such a 400 is to change the named field on the fallback entry or set it to `null`; the documentation topic "Fallback with fast mode" gives the specific fix.